A freelance translator, Inês, often asks an AI model how long it will need to draft a long document before she promises a delivery time to a client. She wants to know whether any recent change addressed how well the model judges its own working time.

Anthropic's claude.com changelog has an entry on exactly this, dated December 21, 2026, and titled "Better time estimates in Claude Opus 5.6 and Claude Sonnet 5.6." In it, Anthropic stated that Claude Opus 5.6 and Claude Sonnet 5.6 now gave more realistic estimates of how long their own work would take. The entry was filed under the Engineering department and the API account type. The claim covers these two named models, and it concerns their estimates of their own work.